**`/loop` without an interval in Claude Code**

`/loop` given only a prompt makes Claude choose the timing dynamically instead of following a fixed cron schedule:

```text
/loop check whether CI passed and address any review comments
```

After each iteration, Claude picks a delay between one minute and one hour based on what it observed. Waits are short while a build is finishing or a PR is active, and longer when nothing is pending. Claude Code prints the chosen delay and the reason for it at the end of every iteration.